**Telling an approval apart from a comment**

A reviewer who comments on a design review has not necessarily approved it. Anyone asking Claude to chase a review in Slack should therefore spell out which outcome finishes the job, for example by writing that done means approved rather than just commented on. Stating what "done" includes belongs in the prompt whenever Claude Tag is asked to follow an approval until it closes.